A seller who wants to know which accounts visited the website, which scores jumped, who started engaging, which companies are hiring or in the news, which opportunities changed, and which buyers or champions moved on can get that from one skill. It looks for changes since the last check, puts the items that need action in ranked order, and passes the follow-up along. That skill is `watchlist`, one of the skills in the Common Room plugin, a partner-built plugin kept in Anthropic's anthropics/knowledge-work-plugins GitHub repository.